A clear statement of a plugin's purpose and scope is the first thing Claude needs before planning any components. To reach it, Claude asks only about what remains unclear after the user's opening request: the plugin's job and the problem behind it, its users and their context, any external tools or services involved, and any comparable plugin or workflow. A summary goes back to the user for confirmation. This step is Discovery, Phase 1 of the create-cowork-plugin skill in Anthropic's knowledge-work-plugins repository.